**What failures should my code expect when it fetches a skill version from the Claude API?**

Plan for two groups. The Get Skill Version endpoint, `GET /v1/skills/{skill_id}/versions/{version}`, has two specific error codes: `claude_code_key_creator_not_member` and `organization_on_hold`. Both arrive with HTTP status 400, so the status alone won't tell you which one occurred. Read `error.details.error_code` in the response body to distinguish them. The second group is the general HTTP errors, which any Claude API method can return, this one included. A handler that matches only the two named codes is therefore incomplete and needs a fallback branch for other error responses.